**Q: My `checkout` hook clones from a mirror on local disk and dies with `fatal: transport 'file' not allowed`. Why? Claude Code self-hosted runner.**

On Claude Code v2.1.280 or later, the runner sets `GIT_ALLOW_PROTOCOL` to `https:http:ssh` for git in the `checkout` and `post-session` lifecycle hooks. A clone, fetch or push that uses a local path or a `file://` URL fails with `fatal: transport 'file' not allowed`, and a `git://` URL fails with `fatal: transport 'git' not allowed`.

To use a different list, set `GIT_ALLOW_PROTOCOL` in the runner's environment, and the runner leaves it as you set it. A `git -c` option in the hook won't change it. Self-hosted environments are in public beta on Team and Enterprise plans.